**When `$.ui.notify` rejects**

`$.ui.notify`, the Claude Code mods API call that sends a terminal notification, normally resolves to an object with `isSent`. It rejects in three situations: the `text` argument isn't a string, another mod's hook on `ui.notify` returns `{ deny }`, or the write to the terminal fails. A rejection handler covers those cases, as the second argument to `then` does here:

```javascript
const fallBack = () => $.ui.toast('Turn finished')
$.ui.notify('Turn finished').then(sent => {
  if (!sent.isSent) fallBack()
}, fallBack)
```